A journalist is comparing how several countries handled the same issue. Statutes alone will not do, because he also wants court decisions, what regulators advised, whom they took action against, and how the laws came to be passed. The Lawstronaut plugin in the Claude marketplace lists all of these types of material. It connects Claude to the Lawstronaut MCP, a Model Context Protocol server that, according to the plugin's listing, gives access to legislation, regulations, case law, regulatory guidance, enforcement actions, legislative history "and more" across 170+ jurisdictions. Case law covers his court decisions, regulatory guidance and enforcement actions cover the regulators' side, and legislative history covers the background of each law. The server's tools include one named `list_jurisdictions`.